# Lab exercise: make a thinking prefix check test fail, then pass

**Goal:** show that your integration never alters content ahead of a thinking block. On models with preserved thinking, such as `claude-fable-5-1`, the Claude API's prefix check treats a block as invalid when what precedes it has changed. Run both parts through your own code, sending `anthropic-beta: thinking-binding-controls-2026-08-01` on each request.

## Part 1: break it

Start a session whose prompts make Claude think, then change something deliberately, such as adding a `system` prompt on the third request only. Set `thinking.block_binding.prefix_mismatch_behavior` to `"drop_block"`. With that value the response lists all invalid blocks and doesn't halt at the first. A test is trustworthy once you have watched it fail.

## Part 2: run it for real

Remove the deliberate change and send `"error"` on every request, so any change your code makes produces the 400 error and fails the build. Ordinary turns never reach the risky code, so include sessions that compact, add tools late, change instructions, switch models, or resume.

## Reading the result

No error and no `prefix_binding_mismatch` entry is a clean run. It covers only the blocks checked in the sessions you ran, and it proves nothing when:

- no thinking blocks were in the session;
- your code removes all thinking;
- the model lacks preserved thinking;
- the beta header was absent and the model might let failing blocks through without an error.

## Extension

Reasoning can also disappear with no error. Under the beta header, `"drop_block"`, a batch item, a model switch, and a move to another account each leave an entry. Code that sends no thinking back leaves none, so inspect your request bodies for `thinking` blocks.